**Q: Our older integration sends an `anthropic-beta` header for Claude's code execution tool. Is that still required, and do we have to strip it out?**

Neither. The three current versions of the Claude API code execution tool, `code_execution_20250825`, `code_execution_20260120` and `code_execution_20260521`, all work without an `anthropic-beta` header. Listing the tool in your request is enough, as in this Python SDK argument:

```python
tools=[{"type": "code_execution_20250825", "name": "code_execution"}]
```

The legacy code execution beta headers remain valid opt-ins, so a client that still sends one doesn't have to remove it. New code can leave the header out.